The workspace list of a Claude API telemetry destination, set through `workspace_ids` in the `workspaces` object, does not accept archived workspaces as new entries. There is one allowance: if an archived workspace is already on the list, an update can keep it there. A telemetry destination is an OpenTelemetry endpoint registered for an organization, and the list decides which workspaces it includes or excludes.